Existing Claude Platform workspaces keep their settings after an organization sets a policy for Enterprise Frontier Safeguards (EFS, in beta). Moving one of them to EFS is a separate action: open the Data retention page in the Claude Console, switch to the workspace, select **Enterprise Frontier Safeguards**, your storage and optionally your key, and save. The step is needed because **Policy for new workspaces** applies to new workspaces, as its name says.